**tres-erp-rule-suggestions**

`tres-erp-rule-suggestions` is a skill in the TRES Finance plugin for Claude Code, kept in the `anthropics/claude-plugins-community` GitHub repository under `tres-finance-plugin/skills/tres-erp-rule-suggestions/SKILL.md`. It guides users through creating ERP accounting rules for crypto organizations on the Tres Finance platform. The skill maps every transaction type to the correct chart of accounts entries, and it uses a layered rule engine to do so. The plugin's README lists it as "ERP rule mapping for accounting entries".